A plant nursery's website answers gardening questions with Claude, and the company pays through Google Cloud Marketplace. Its Python developer is filling in a deployment template and has added a field for the full API address, which she plans to paste into the code.

That field is unnecessary on Claude Models on Google Cloud (Anthropic managed), the Anthropic-operated Claude API reached through a Google Cloud project. Configuration there consists of three values: a project ID, a workspace ID and a location. The location defaults to `global` and should be left at that. The beta `AnthropicGoogleCloud` client builds the endpoint from these values, so SDK code should never contain a hand-written URL.

```bash
export ANTHROPIC_GOOGLE_CLOUD_PROJECT=nursery-web
export ANTHROPIC_GOOGLE_CLOUD_WORKSPACE_ID=wrkspc_...
# ANTHROPIC_GOOGLE_CLOUD_LOCATION is left at its default, global
```

```python
from anthropic import AnthropicGoogleCloud

client = AnthropicGoogleCloud()
```